# Which source answers which question in the competitive-brief skill

This guide covers the competitive-brief skill from the Marketing plugin in Anthropic's knowledge-work-plugins repository. The skill has Claude search the web on each competitor in five areas: company website, recent news, content strategy, review sites and comparisons, and job postings, the last being optional.

**What has the competitor done lately?** Recent news is the place to look. The window is the last 6 months, and it takes in press releases, funding announcements, product launches and partnerships.

**What search terms does it pursue?** SEO tools offer keyword rankings, estimates of organic traffic and content gaps. A profile's content strategy part records the terms a competitor appears to target, next to blog frequency and topics, content types, social media approach and thought leadership themes.

**What do customers dislike?** The weaknesses part of a profile draws complaint and criticism themes from reviews, and it also lists vulnerable areas and gaps in messaging or positioning. For user sentiment, the skill points to community forums such as Reddit and Discourse and to industry chat groups such as Slack communities.

**How much is it talked about?** Social listening follows mentions, sentiment and share of voice across social platforms.

**How is the business performing?** Financial filings show revenue, growth rate and investment areas, and the skill lists them for public companies.

**How often should the questions be asked?** The skill recommends full research across all sources quarterly, a monthly scan for new announcements, content and messaging changes, and ongoing alerts for brand mentions, press and job postings.